The team behind a language-tutoring app splits its traffic between two workspaces, and a developer wants to know which action starts the log of Anthropic staff viewing a given workspace's data.

That log is Access Transparency. With Enterprise Frontier Safeguards (EFS) or Enterprise Data Controls (in beta on Claude Platform), it turns on one workspace at a time. On Claude Platform or Claude Models on Google Cloud (Anthropic managed), any of three changes to a workspace triggers it:

* Turning on EFS, which lets the team bring its own storage and do its own review.
* Attaching a customer-managed key.
* Turning off Anthropic Human Review, in which a small Anthropic team reviews what automated safety monitoring finds.

On Claude Models on Google Cloud (Anthropic managed), EFS is the only way to turn Human Review off. Changing one workspace leaves the other as it was.